A moving company's dispatch agent on Claude Managed Agents calls two tools that the company's own application runs: one estimates truck size, and one reassigns a crew. The developer has written an ad hoc gate that halts crew changes until a dispatcher agrees.

On December 9, 2026, custom tools in Claude Managed Agents gained permission policies, which cover this need. With `auto`, the server checks each call, which suits the estimate tool. With `always_ask`, you approve each call yourself, which suits crew reassignment. Because the application executes custom tools, it must run only the calls that are allowed.

The release also changed what the API returns. Responses began showing `always_allow` on custom tools that have no policy. If the company deploys its configuration with the `ant` CLI, it needed to update `ant` before the next `ant apply`.